A workflow run, the background multi-agent program of Claude Managed Agents (beta; not on Amazon Bedrock), can be shaped by plain instructions to the agent that writes it. Three kinds of guidance illustrate this for contract review:

- Splitting: one agent per contract, then a second agent checks every contract for missed issues, and anything failing review is redone and reviewed again.
- Failure handling: one agent's failure must not fail the run, and an unread contract gets listed as not covered and reported at the end.
- Duration: "Give the run a one-hour time limit."